A developer at an energy analytics company tries to give Claude in Slack access to a new repository. The request fails with an error that mentions encryption keys, and as far as she knows the company hasn't started using its own key.

The response is `400` with `cmek_not_ruled_out`, from the Claude Tag API (beta, Claude Enterprise organizations only). CMEK stands for customer-managed encryption key. Active use of a key isn't required for this error. An organization gets it when adding to a Bundle if it is approved for CMEK, or if it has a setup in which Anthropic cannot rule out such a key.

For organizations in that position, remove-only requests are allowed, but removed items might not be addable again. Organizations that do use CMEK can see the same code, and their removals can return `403`. Her Anthropic account team can tell her what the organization can change.